An aquarium's staff portal caches each Claude transcript under a key built from the session ID and its `updated_at` value. For Claude Duet conversations, keepers report that yesterday's exchanges are absent from the portal.

The cache key is the cause. A Claude Duet session, which the Compliance API remote session endpoints return in beta with `product_surface` `claude_duet`, can gain messages without its `updated_at` changing. The key stays identical, so the stale copy keeps being served. For these sessions the portal should expire entries on a timer and refetch periodically, using its Claude Enterprise Compliance Access Key:

```bash
curl --fail-with-body -sS \
  "https://api.anthropic.com/v1/compliance/apps/sessions/remote/$SESSION_ID/messages?order=desc" \
  -H "x-api-key: $ANTHROPIC_COMPLIANCE_ACCESS_KEY" \
  -H "anthropic-version: 2026-10-21"
```

Passing `order=desc` reverses the default oldest-first order, which puts the latest messages on the first page.